Game developer Hiro returns from lunch and finds that Claude Code has stopped checking his asset build. He never pressed a key to halt it, and the build is still going.

He had started a self-paced loop, meaning `/loop` with a prompt but no interval, where Claude picks the delay before the next run at the end of each iteration. In Claude Code, such a loop can also stop when an iteration ends without Claude scheduling the next one, which would explain the silence.

For a safety margin, `CLAUDE_CODE_LOOP_KEEPALIVE` is the way to get one extra iteration about 20 minutes later in that situation. It provides a single additional run. If Hiro prefers a set cadence regardless, a fixed-interval loop such as `/loop 5m` runs until he cancels it or 30 days pass.